Information that Claude has already read from a thread persists elsewhere in a Claude Code project (Projects, public beta). The coordinating project conversation retains it, and so do the other threads, even after the thread it came from is gone. So if you brought a claude.ai chat or cloud session in with **Move to project** and later delete the resulting thread, that deletion doesn't erase what was read from it.